OpenTelemetry spans from one Claude API workspace can arrive at several endpoints. Two conditions decide which ones: the endpoint's destination must be enabled, and it must cover the workspace. Every destination meeting both conditions receives the spans. These targets are called telemetry destinations, represented by the beta `BetaTelemetryDestination` object, and their owner is the organization.